**A fixed index is the wrong way to read a Claude tool call**

Expecting the tool call at a set place in a Claude Messages API response can go wrong, since the `content` array might open with text blocks and put the call after them. The safe approach in the Python SDK is to scan the array and take the first item of the wanted kind:

```python
tool_use = next(block for block in response.content if block.type == "tool_use")
```

The same scan retrieves Claude's closing reply from the response that follows the tool result, with the test changed to `block.type == "text"`. Both lookups depend on the block's `type` attribute.